**Q: The user profile version of `data_controls` sits outside `/v1/organizations`. Does that mean a Console Admin API key is fine there?**

No. Both requests that set encryption keys or buckets for Claude Models on Google Cloud (Google managed) are closed to a Console Admin API key:

```
POST /v1/organizations/providers/google/projects/{project_number}/data_controls
POST /v1/user_profiles/{user_profile_id}/providers/google/data_controls
```

That holds even with **Allow API keys to perform sensitive actions** on in the Claude Console, because this key type doesn't belong to a user or service account. Use an access token and mind the scope: the project request needs `org:admin`, while the user profile request needs `user:developer` or `workspace:developer` instead. If your tool takes only an API key, use a personal key or service account key that's scoped to the organization, with the setting on.